**Using one set of agent instructions in several tools**

A developer who works in Claude Code, OpenAI Codex and VS Code with GitHub Copilot can write instructions for a task once and use them in all three. The way to do it is to put the instructions in a `SKILL.md` file inside a folder, which makes them an Agent Skill. This portability comes from Agent Skills being an open format, and it holds on one condition: the agent has to be compatible with the format, as those three are.